**What is a fallback credit token tied to on Google Cloud, where we have no workspace?**

*We use Claude Models on Google Cloud (Google managed). Can we redeem refusal credits at all, or is that only for the direct Claude API?*

You can. Fallback credit redemption, where a refused request returns a token that a retry on another model redeems, is in beta on these platforms:

- Claude API
- Amazon Bedrock, including bedrock-runtime
- Claude Platform on AWS
- Claude Models on Google Cloud, both Anthropic managed and Google managed
- Microsoft Foundry

Claude Models on Google Cloud (Google managed) and Amazon Bedrock have no workspaces, so there the token is bound to your caller identity. Those two platforms also return a 400 error for the `server-side-fallback-2026-07-01` beta, so use another one, such as `fallback-credit-2026-07-01`.